`requests` and `BeautifulSoup` supply the article text in the summarization example of the April 2024 Claude Cookbook recipe "Extracting structured JSON using Claude and tool use". The Python code downloads the page with `timeout=30`, parses the HTML with `"html.parser"`, and joins the text of every `<p>` element with spaces. The resulting `article` string goes into the prompt for Claude.

```python
url = "https://www.anthropic.com/news/third-party-testing"
response = requests.get(url, timeout=30)
soup = BeautifulSoup(response.text, "html.parser")
article = " ".join([p.text for p in soup.find_all("p")])
```